**I've used Okta for years, and our backend jobs are set up there as service applications. A colleague said Claude API federation only works with SPIFFE, so we'd need to deploy SPIRE first. Is that right?**

Your colleague is mistaken. Okta service application identities can be federated to the Claude API with Workload Identity Federation (WIF), the feature that authenticates workloads using short-lived identity tokens from your own identity provider. In your case, that provider is Okta.

SPIFFE is a separate WIF option for workloads that hold SPIFFE identities, issued by SPIRE (the open-source reference implementation) or another conformant issuer. Since your jobs already have identities as Okta service applications, Okta federation is the path that fits, and the guide for it is "Use WIF with Okta".